How do you keep costs bounded if your code never handles a pause itself and the SDK resumes for you? Set the limit that the SDK provides on how many resuming requests it sends. Parameters such as `max_tokens` and `server_timeout_minutes` will not do that job, since they restrict only one request. This guidance applies to automatic resuming with Resumable Messages, which the Claude API provides in beta.